**Applying URL rules to page traffic in TypeScript**

Suppose requests made by pages should follow the rules you already apply when Claude calls `navigate`. In a Playwright-based driver for the browser toolset (beta, Anthropic TypeScript SDK), obtain each address with `route.request().url()` and hand it to your own `isAllowed(url: string): boolean` function, the one behind your `urlPolicy`. A refused request is aborted with the code `"blockedbyclient"`. Playwright's `context.route`, awaited on the browser context, wires this up:

```typescript
await context.route("**/*", (route) =>
  isAllowed(route.request().url()) ? route.continue() : route.abort("blockedbyclient")
);
```